**Welcome note for the engineer who owns the tool handler**

You are taking over the application code that answers tool requests from `claude-opus-5-6`. Our integration uses programmatic tool calling, a stable feature on the Claude API, Claude Platform on AWS, Claude Models on Google Cloud (Anthropic managed) and Microsoft Foundry (hosted on Anthropic). With it, the caller of your tool is usually a Python program that Claude wrote.

One request unfolds in five stages. Claude writes Python that treats the tool as a function. Code execution runs that Python in a sandboxed container. At the tool call, the program pauses and the API hands you a `tool_use` block. You send back the result and the program picks up where it stopped. After all code execution has finished, Claude receives the final output and carries on with the task.

Your work begins at the pause. The response has `stop_reason: "tool_use"`, a `container` ID, and a `tool_use` block whose `caller` field points to the code execution run that made the call. Nothing is finished at that moment, and the program cannot complete until your result arrives.

The text that you put in the `tool_result` becomes a string returned by an async function that takes one dict of arguments. When the program needs structure, it parses the string itself:

```python
rows = json.loads(await query_database({"sql": "<sql>"}))
```

A line like that one only works if the text you returned is JSON.

The tool is reachable from code because its definition contains `"allowed_callers": ["code_execution_20260120"]`. That field guides Claude strongly, but it does not block direct calls at the API level. Keep the handler ready for a direct `tool_use` as well, and never treat `allowed_callers` as a security boundary.